The 403 scope error of the Claude Compliance API reports two lists: the scopes on the calling key and the scopes the endpoint accepts. Here a key limited to the Activity Feed called an endpoint that needs something else:

```json
{
  "error": {
    "type": "permission_error",
    "message": "Missing required scopes. Got: ['read:compliance_activities'] Needed one of: ['read:compliance_user_data', 'read:org_audit']"
  }
}
```

The delete endpoints word the second list differently, with `Needed: [...]` replacing `Needed one of: [...]`.